In a property management chat widget, the beginning of the agent's reply is sometimes missing. The Ruby backend posts the tenant's question first and only then starts listening for output. That order loses events in Claude Managed Agents, because a session's event stream delivers only what occurs after the stream opens. The remedy, called stream-first, is to open the stream and then send the message. With the Ruby SDK:

```ruby
stream = client.beta.sessions.events.stream_events(session.id)

client.beta.sessions.events.send_(
  session.id,
  events: [{
    type: "user.message",
    content: [{type: "text", text: "Summarize the move-out checklist"}]
  }]
)
```

The backend then reads events with `stream.each`, printing the text of `:"agent.message"` events. Earlier events do not come through the stream. They can be fetched separately with `client.beta.sessions.events.list(session.id)`, which is how a reconnecting client catches up.